The unit rule is the fifth of the rules that every handoff contract follows in Claude for Manufacturing, a plugin in the GitHub repository anthropics/claude-plugins-official. A handoff contract defines the shape of data that one skill emits and another skill consumes. The unit rule requires every quantity in that data to carry its unit: a count comes with its unit of measure, and an amount of money comes with its currency code. A contract therefore never holds a bare number in any place where the unit could vary.